**Q: Pregnancy reporting only concerns female participants, doesn't it? I'm looking at what Anthropic's clinical-trial-protocol skill generates.**

It is broader than that. Subsection 8.3.9 of the clinical-trial-protocol skill, in the anthropics/healthcare repository, covers a pregnancy in a female participant and also a pregnancy in the partner of a male participant. Both are reported to the sponsor within 24 hours of awareness, and male participants must report if their partner becomes pregnant during the study.

For detection, women of childbearing potential (WOCBP) have a serum β-hCG test at screening and urine pregnancy tests at later visits. Participants also self-report any missed menstrual period or suspected pregnancy immediately. The pregnancy report form records the estimated date of conception, the estimated due date and the pregnancy test result.